# Questions and Answers on inbox-manager Handoffs

These answers describe the inbox-manager skill in Anthropic's Small Business plugin, which triages a business owner's email and passes some messages to other skills in the plugin. Each such transfer is a handoff.

**A customer has replied about an overdue invoice. Who takes it?**
The `invoice-chase` skill does. It owns the collection thread from there, along with the payment arrangement.

**What happens to an email carrying an NDA?**
Any attached contract, NDA, MSA or agreement is routed to `contract-review`, which marks non-standard terms and returns a redline.

**Is there a separate skill for meeting requests?**
No handoff takes place. Meeting requests, calendar back-and-forth and agendas for meetings already booked remain in inbox-manager, which drafts the answer following `reply_drafting.md` and points out any calendar conflict. Claude is told never to book, accept or decline, and to report that the reply is drafted and waiting.

**Does the receiving skill have to start from nothing?**
It does not. To avoid repeated work, inbox-manager supplies the triage bucket it had chosen for the item, whatever deadline or amount it extracted, and whether anyone at the business has already answered.

**What if the right skill is not installed?**
Claude says which skill is missing, by name, and keeps the item, without discarding it or claiming it was dealt with. In the skill's own example, two vendor bills stay in "needs you" with their due dates pulled out because `ap-processor` is absent. Installing the skill or doing the work by hand is then the owner's decision.